A bot that only transcribes a Zoom meeting needs sound but no video, and it uses an OBF token to join external meetings. The Zoom plugin for Claude, a partner-built plugin, expresses this in the Meeting SDK join parameters of its Linux transcription bot guide:

```cpp
auto& params = join_param.param.withoutloginuserJoin;
params.isVideoOff = true;
params.isAudioOff = false;
params.app_privilege_token = obf_token;
```

Video is switched off through `isVideoOff`, audio stays on through `isAudioOff`, and the field that takes the OBF token is `app_privilege_token`.